**Claude Fable 5 and Claude Mythos 5 compared**

Anthropic announced Claude Fable 5 and Claude Mythos 5 together. They are the same underlying model, released in two forms for two audiences.

| | Claude Fable 5 | Claude Mythos 5 |
|---|---|---|
| Model ID | `claude-fable-5` | `claude-mythos-5` |
| Audience | All customers | Project Glasswing participants |
| Safeguards | Runs safety classifiers | Lifted in specific areas |
| Input price | $10 per million tokens | $10 per million tokens |
| Output price | $50 per million tokens | $50 per million tokens |
| Context window | 1M tokens | 1M tokens |
| Adaptive thinking | Always on | Always on |

**What the two share.** Pricing is identical, at $10 for each million input tokens and $50 for each million output tokens. Each model has a context window, the amount of text measured in tokens that a model can work with at once, of 1M tokens. Adaptive thinking is always on in both.

**Where they differ.** The differences concern safeguards and access. Anthropic describes Claude Fable 5 as a Mythos-class model that it made safe for general use, and at announcement the company called it the most capable model it had opened to all customers. Claude Fable 5 runs safety classifiers. In Claude Mythos 5, safeguards are lifted in specific areas, and that model goes to participants in Project Glasswing.